`GET /v1/compliance/apps/sessions/remote`, the Claude Compliance API endpoint for remote sessions (those running in the cloud), refuses a `project_ids[]` filter whose projects together hold more than 5,000 sessions. It answers with a 400 `invalid_request_error` stating that they have too many sessions to list by project. Two fixes exist: name fewer projects in the request, or omit the filter and match on each session's `claude_project_id`. The second route has a cost, since an unfiltered list leaves out some sessions.